The `cold-start-interview` skill belongs to the `ai-governance-legal` plugin in Anthropic's `claude-for-legal` GitHub repository. It interviews an AI governance team and records what it learns as a practice profile, a file describing how that team works. The skill draws on three kinds of material: the team's AI policy, a reference impact assessment and its key vendor AI agreements. The finished profile is written to this path:

```
~/.claude/plugins/config/claude-for-legal/ai-governance-legal/CLAUDE.md
```